**To have Claude answer in a Zoom chatbot, I just call it inside the `bot_notification` handler and send the text back, correct?**

Correct, and that is the LLM integration pattern in the Team Chat skill of the partner-built Zoom plugin (in Anthropic's knowledge-work-plugins repository). The `bot_notification` webhook event fires when a user messages the bot or uses a slash command. The handler pulls `toJid`, `cmd` and `accountId` from the payload, where `cmd` is the user's input. It passes `cmd` to the model through `callClaude`, the example's function for the LLM call, and replies with `sendChatbotMessage`, wrapping the result in a `message` component.

```javascript
case 'bot_notification': {
  const { toJid, cmd, accountId } = payload;

  // 1. Call your LLM
  const llmResponse = await callClaude(cmd);

  // 2. Send response back
  await sendChatbotMessage(toJid, accountId, {
    body: [{ type: 'message', text: llmResponse }]
  });
}
```